**Q: `read-only` on an OpenShell endpoint means a POST is still blocked, right?**

Right. In an NVIDIA OpenShell `--add-endpoint` rule, `read-only` allows three HTTP methods: `GET`, `HEAD` and `OPTIONS`. The OpenShell demo in anthropics/claude-quickstarts, which runs Claude Managed Agents sessions in policy-governed sandboxes, opens one host this way, with `$sandbox` holding the sandbox's name:

```sh
openshell policy update "$sandbox" \
  --rule-name example \
  --binary /usr/bin/curl \
  --add-endpoint example.com:443:read-only:rest:enforce
```

Once the rule is loaded, fetching `https://example.com` with curl from inside the sandbox returns `200`. A `POST` to the same host still gets a 403, because that method is not among the three that `read-only` permits.